**`type: "command"` and `type: "http"` (Claude Code hooks)**

`type: "command"` defines a command hook, which runs a shell command. The script reads the event's JSON input from stdin and reports back through exit codes and stdout. `type: "http"` defines an HTTP hook, which sends that JSON input to a URL as an HTTP POST request. The endpoint replies in the response body, using the JSON output format that command hooks use.